A request that was running on another computer may still complete after its Claude for Government session has been revoked, although no further request can begin. The browser or Claude application there receives no live notice. On its next attempt to use the session it is refused and asks the user to sign in. This is the behavior of signing out another session from the web portal's **Sessions** tab.